**Design note: a nightly report agent on Claude Managed Agents**

*Goal.* Each night, an agent gathers figures with a command-line tool and writes a report. The work is split among several threads in a multiagent session, and our service tracks progress through webhooks.

*Starting the session.* We considered running a scheduler of our own that creates a session each night. We chose a scheduled deployment, a Claude Managed Agents feature added on June 9, 2026, that runs sessions on a cron schedule. With it, we have no scheduler to manage.

*Authenticating the CLI.* The command-line tool reads its token from an environment variable. Managed Agents vaults support environment variable credentials, which securely inject secrets into the agent's sandbox. They are meant for CLIs, SDKs and other services that authenticate through environment variables, which describes our tool. The token will be stored in a vault as a credential of that kind.

*Attributing events.* Several threads work within one session, so our webhook handler has to know which one caused an event. The `session.thread_*` webhook events carry a `session_thread_id` field that identifies the multiagent thread that triggered the event. The handler will key its progress records on that field.

| Need | Managed Agents feature |
|---|---|
| Run on a recurring timetable | Scheduled deployment with a cron schedule |
| Give a CLI its secret | Environment variable credential in a vault |
| Tell threads apart in webhooks | `session_thread_id` on `session.thread_*` events |